**Q: I asked Claude for a morning digest widget on my iPad. Where does the fresh content come from, and is it free?**

For content such as a morning digest, Claude sets up a scheduled task, and the widget gets its content from that task. The runs aren't free of usage: each one counts toward your plan's usage limits. Once you're past those limits, a run uses usage credits if you have them turned on.

This applies to the Home Screen widgets you ask Claude to make in the Claude app for iPhone and iPad, which are in beta on the Pro, Max, and Ultra plans and need iOS 26.4 or iPadOS 26.4 or later. You can delete the task under Scheduled if you want the runs to end.